Adding up Claude spend for a bike-repair scheduling app, a developer calls Python's `sum()` on the cost values and gets a type error. Their quick fix produces a total a hundred times too large.

Both problems come from the format. In the Usage and Cost Analytics API (beta), `GET /v1/organizations/analytics/cost` returns `amount` and `list_amount` as decimal strings, not JSON numbers. They count cents, with six decimal places: `"41280.000000"` means $412.80 and `"51600.000000"` means $516.00. Parse each string, then divide by 100:

```python
from decimal import Decimal

client = anthropic.Anthropic()

rows = client.beta.organization.analytics.cost.list(
    starting_at="2026-09-01T00:00:00Z",
    ending_at="2026-10-01T00:00:00Z",
    group_by=["model"],
)

dollars = sum(Decimal(row.cost.amount) for row in rows) / 100
```

No currency conversion between rows is needed, because `currency` is always `"USD"`. The Python SDK sends the required beta header.